Browsing an Anthropic-run catalog, an engineer at a solar installer spots an add-on for the field crews' Slack channel. Her script's attempt to add it returns `400` with `plugin_not_available`.

She is calling Update Bundle Plugins in the Claude Tag API (beta, limited to Claude Enterprise organizations), which sets the plugins of a Bundle, the instructions and access attached to Slack channels. Several conditions concern where a plugin comes from:

* The organization owns it, or Anthropic publishes it. A member's own plugin can't be added.
* If its marketplace is one Anthropic publishes, the organization hasn't hidden that marketplace.
* Some plugins from Anthropic's marketplaces first need the marketplace added or the plugin approved in claude.ai.
* Content scanning doesn't withhold it.

Because Anthropic publishes this plugin, ownership passes, so she checks the marketplace, approval and scanning next. Administrator and group settings can cause the same error.